Cache invalidation in Claude's prompt caching is triggered by any change to cached content, because the cache only matches identical content. Modifying even a single character in a tool schema description, a system prompt or any other cached content invalidates that cache entry. Claude then treats the content as completely new and creates a fresh cache entry. The Claude Academy course "Claude with Google Cloud's Vertex AI" describes the cache as extremely sensitive to changes.